# How to give the Claude Code Base Action an MCP server

The Claude Code Base Action (`anthropics/claude-code-base-action@beta`) runs Claude Code inside a GitHub Actions workflow. An MCP server is a separately configured server whose tools Claude can use during the run. Connecting one takes three steps.

**1. Describe the server.** The configuration is a JSON object whose top-level key is `mcpServers`. Each entry under it is a server name mapped to a `command`, a list of `args`, and an `env` object of environment variables such as an API key.

```json
{
  "mcpServers": {
    "server-name": {
      "command": "node",
      "args": ["./server.js"],
      "env": {
        "API_KEY": "your-api-key"
      }
    }
  }
}
```

**2. Pass the configuration.** The `claude_args` input hands extra arguments directly to the Claude CLI, and MCP configuration travels in its `--mcp-config` flag. The flag accepts a path to a file like the one above, or the same JSON written inline as a string:

```yaml
claude_args: >-
  --mcp-config '{"mcpServers":{"server-name":{"command":"node","args":["./server.js"],"env":{"API_KEY":"your-api-key"}}}}'
  --allowedTools "Bash(git:*),Read,Glob,Grep"
```

**3. Allow the server's tools.** The `--allowedTools` flag can sit beside `--mcp-config` in the same `claude_args` value. An MCP tool is listed there under a name of the form `mcp__<server-name>__<tool>`, with two underscores between the parts. The complete step below loads the configuration from a file and allows one tool from the server:

```yaml
- name: Run Claude Code with MCP and custom tools
  uses: anthropics/claude-code-base-action@beta
  with:
    prompt: "Access the custom MCP server and use its tools"
    claude_args: |
      --mcp-config "mcp-config.json"
      --allowedTools "Bash(git:*),Read,mcp__server-name__custom_tool"
    anthropic_api_key: ${{ secrets.ANTHROPIC_API_KEY }}
```